**Blocking nested sessions by JSON import**

An administrator who wants to stop Claude from starting nested sessions, which are separate sessions for a task in Code, won't find the tools to select in the Claude Desktop on third-party (3P) in-app configuration window or in the Enterprise Admin Console. Neither tool picker offers them.

The way through is a JSON import of the full configuration in which `disabledBuiltinTools` includes `mcp__ccd_session__start_session` and `mcp__ccd_session__hand_off_to_session`. Take care in the console: whatever is imported there replaces the existing configuration, which makes the current configuration the right starting point for the edit.